Before any protocol work begins, a user of Anthropic's clinical-trial-protocol-skill (in the anthropics/healthcare repository) is meant to see a welcome message and be asked a yes/no question about whether they are ready. The instructions have Claude wait for that confirmation, and only then move straight to the Full Workflow Logic, where the subskills for each step run automatically one after another. The skill marks this ordering as critical and calls it the "SIMPLE START" approach.